**`display` doesn't create thinking blocks**

The `display` field of the Claude Messages API `thinking` object chooses the text for thinking blocks that exist, and it never adds a block. When Claude skips thinking for a request, the response holds no thinking block under `"summarized"`, `"omitted"`, `"updates"` or `"titles"`. With adaptive thinking on Claude Opus 4.8, for example, Claude determines whether to think, so this setting can yield a response without a block:

```json
"thinking": {"type": "adaptive", "display": "summarized"}
```